**Worked example: two users, two bootstrap responses for Claude for Office**

Suppose an administrator hosts a bootstrap endpoint, the HTTPS handler that the Claude for Office add-in calls at startup to fetch per-user JSON. The manifest carries the defaults for the whole organization, and the handler returns only the keys that differ from them.

The first user needs nothing special. The handler returns an empty object, which is a valid response meaning that this user gets the org-wide config:

```json
{}
```

The second user should have one feature locked and a model picker of their own. Two keys cover this:

```json
{
  "disabled_features": ["skills.authoring"],
  "available_models": [{ "id": "claude-opus-4-8", "label": "Opus 4.8" }, "claude-sonnet-5"]
}
```

Each key needs a check before it ships. `disabled_features` takes feature slugs from the vocabulary that the manifest key uses, and it replaces the manifest's list for this user. Any slug that the manifest locks for everyone has to be written into this array again. `available_models` is also an override, so the array must name every model the user should keep. Its entries can be bare ids such as `"claude-sonnet-5"`, objects with an `id` and a `label`, or both together.

Neither response includes `bootstrap_expires_at`, so each config lives until the Office taskpane reloads. Had the handler set that key to an epoch timestamp marking when the config goes stale, the add-in would re-fetch before that moment. The timestamp may be in seconds or in milliseconds, and the unit is auto-detected.